# Worked example: resubmitting an old Claude Code prompt that contained a paste

Devi once pasted a 120-line stack trace into Claude Code. The input box collapsed it into a placeholder, and her prompt looked like this:

```
Explain this crash: [Pasted text #1 +120 lines]
```

**In a later session,** she recalls the prompt from command history and submits it. The whole trace is sent again, because Claude Code stores the content behind each placeholder under `~/.claude/paste-cache/`.

**While editing a recalled copy,** she presses `Ctrl+W` to delete a word, and the deleted range reaches into the placeholder. Claude Code removes the placeholder whole. `Ctrl+Y` pastes the deletion back. The line shortcut `Ctrl+K` behaves the same way.

**After the cache file expires,** things differ. Files older than `cleanupPeriodDays` are deleted, so the trace is gone. When she resubmits, Claude Code shows a notification naming the missing paste and doesn't send the literal placeholder string. Hers is a plain prompt with text remaining, so the placeholder is dropped and "Explain this crash:" is sent without the trace.

Had the prompt been a shell mode command, a `/` command, or nothing but the placeholder, Claude Code would have cancelled the submission and left the original text in the input. She would then delete the placeholder or edit the command and resubmit.

For her next long log, Devi saves it to a file and asks Claude to read it. Claude can refer to it by path in later turns, and the transcript stays readable.